In-house counsel who want a weekly status update from outside counsel on matters across their portfolio can have the request emails drafted for them. The drafts appear in Gmail when a Gmail MCP server is available and authenticated, and without one they are saved as markdown files at `oc-status/[YYYY-MM-DD]/[slug].md`. In Anthropic's `litigation-legal` plugin, part of the anthropics/claude-for-legal repository, the command for this is `/litigation-legal:oc-status`, where OC stands for outside counsel.